Leaving effort unset gives different results depending on the model a Claude API request names. Send it to Claude Haiku 5.5, Sonnet 5.6 or Opus 5.6 and effort is `medium`; send it to Claude Fable 5.2 and effort is `high`. A third case exists: a model with no listed value lacks support for the effort parameter altogether. The specification that records this for each model is its default effort.